**A platform for agents, apps, and automations in the Claude marketplace**

Agents, apps, and automations are the three things that one platform listed in the Claude marketplace says it is made for building. Its listing calls it AI-native, and the platform's name is Tines 3B. The same page presents a connector, added with an "Add to Claude" button, that lets Claude work directly in the user's 3B tenant.